This 400 `invalid_request_error` comes from the Claude API when Claude Sonnet 5.5 receives `{"type": "disabled"}`:

```text
To turn thinking off on this model, send "thinking": {"type": "between_tools"} instead of {"type": "disabled"}. The model does not think before responding. The short updates it writes between tool calls come back as thinking blocks.
```

Claude Sonnet 5.5 uses `"between_tools"` where other models use `"disabled"`. Resend the request with `{"type": "between_tools"}`, and keep effort at `high` or lower.